Claude support, reached through support.claude.com, is the place to take persistent issues with a valid structured outputs schema. Structured outputs is the Claude API feature that constrains Claude's JSON output or tool input to a schema. When you write in, attach the schema definition itself. The article on getting help is at https://support.claude.com/en/articles/9015913-how-to-get-support.